# State across the life of a Zoom Video SDK session on Linux

A Zoom Video SDK app on Linux has to manage state from start-up through departure. The preflight runbook in the partner-built Zoom plugin, part of Anthropic's knowledge-work-plugins GitHub repository, describes what to confirm at each stage.

The lifecycle has four steps in a fixed order. The app begins by initializing the SDK client or context and registering its event listeners. It then generates or fetches a session token from the backend. With the token in hand, it joins the session and establishes media streams. For the rest of the active session, it handles participant, media and control events.

Three rules govern that event handling. The app keeps each participant's state keyed by user/session IDs. As video, audio and share streams are subscribed and unsubscribed, it reconciles those transitions. It also treats a reconnect or a device change as a first-class state transition.

Cleanup addresses what the earlier steps set up. The app leaves or ends the session and releases its helper and client resources. It also removes its listeners, and the runbook gives the reason: doing so avoids duplicate callbacks on rejoin. Listeners thus appear at both ends of the lifecycle, registered in the first step and removed during cleanup.

The runbook groups one more item with cleanup under the heading "Confirm Cleanup + Upgrade Posture". SDK version compatibility should be re-checked before deployment updates.